An engineering manager at a concert ticketing startup has an afternoon free for training. Her developers have never shipped an AI agent that helps people buy or sell, and she wants to know what they would actually take away from a session before she books the time.

Anthropic lists three learning outcomes for its on-demand webinar "Building Claude Commerce Agents". The first is how to get started with the harnesses, patterns and guardrails for consumer and merchant commerce agents. The second is patterns of successful deployment. The third is key use cases across industries and applications.

For a team new to the work, the first item covers the starting point and the second covers deployment. The webinar's reference implementations include entertainment, alongside retail, travel and telecom. Its featured speakers are Ali Shazal (Applied AI) and Nick Hernandez (GTM Lead for Commerce), both of Anthropic.